# Troubleshooting: Claude Code Prompts for a File Share Although `Read` Is Allowed

**Symptom.** Your settings allow the whole `Read` tool, yet Claude Code asks for permission when Claude reads `\\server\share\file` on Windows or `/net/fileserver/notes.txt` on macOS or Linux.

**Cause.** Both are network paths, meaning paths that can reach another computer (a UNC path on Windows, a `/net` automount path on macOS and Linux). Read, Grep, Glob and Claude's other file-reading tools face a dedicated permission check for them, because the lookup can contact the named host and, on Windows, can hand that host your credentials.

**What won't remove the prompt in Claude Code v2.1.292 and later:**

- An allow rule, even one for the entire tool such as `Read`.
- A PreToolUse hook that returns `"allow"`.
- Auto mode. Its classifier, which otherwise reviews actions in your place, doesn't decide this read, so the prompt comes to you.

Having Claude read the file through the shell doesn't avoid a prompt in Manual mode on Windows. Shell commands have their own check, and a read-only Bash or PowerShell command with a UNC path among its arguments still asks.

**Fix.** Give the share a local path before Claude reads from it.

- On Windows, map the share to a drive letter and pass that drive with `--add-dir` when you launch Claude Code. In PowerShell, for a share mapped to `Z:`, run:

  ```powershell
  claude --add-dir Z:\
  ```

- On macOS and Linux, mount the share at a local path, such as a directory under `/mnt` or `/Volumes`, and have Claude read the files at that location.